**Finding the colleague who can set up the key in Claude**

Suppose a Google Cloud KMS key is planned and a team must decide who handles the Claude side. In a Claude Enterprise organization, that person is an Owner or the Primary Owner. If the organization runs on Claude Platform, look for an Organization Admin. Teams on Claude Models on Google Cloud (Anthropic managed) need someone holding an IAM role, `roles/claude.admin`. The feature that carries these role requirements is customer-managed encryption keys, or CMEK.